A #REF! or #DIV/0! error in a partly filled financial model template can be temporary, appearing because a pre-built formula points at cells that have no data yet and lasting until all inputs are complete. An unexpected result calls for tracing precedents back to a missing or wrong input. Rows and columns must not be removed before formula dependencies have been checked on every tab. This guidance on pre-built formulas comes from Step 2 of 3-statement-model, Anthropic's skill for Claude in the model-builder plugin.